"Will it rain in Denver or in Omaha on moving day?" Questions like this break a moving company's assistant, whose code picks out the first function request in Claude's reply and ignores anything after it.

Parallel tool use is the cause. By default, Claude might call several tools in one Messages API response, so `content` can hold several `tool_use` blocks, each a separate call with its own `id`. Every one of them needs a matching `tool_result` in the next `user` message. A Python version using the `anthropic` SDK, where `run_tool` is the company's own function:

```python
tool_results = [
    {
        "type": "tool_result",
        "tool_use_id": block.id,
        "content": run_tool(block.name, block.input),
    }
    for block in response.content
    if block.type == "tool_use"
]
```

The next request adds an `assistant` message with `response.content` unchanged, then one `user` message whose content is `tool_results`.